An application may have an eval for one class of Claude API traffic and none for another. A passing score on the first reveals nothing about a change made to the second. On the untested path, a quality-neutral change (a free win, for example caching) can go ahead with cost as its sole measurement, labeled that way. A change that exchanges intelligence for cost, for example reducing effort or switching models, should not be applied there at all. Such a change is a tradeoff lever, and without eval coverage it stays a proposal.